Three sources fill the `anthropic-beta` header when Terraform manages a Claude Tag Slack channel: the fixed value `experimental-claude-tag-2026-10-21`, the list configured on the provider, and an optional list on the resource. Editing nothing but the resource's list is an in-place update. When one of its values is no longer accepted by the API, fix the list and then run `terraform apply -refresh=false`. That resource-level list is the `betas` argument of `anthropic_beta_claude_tag_slack_channel` in the Anthropic Terraform provider.